**Q: I just became an organization owner in Claude for Government. Where do I control things like session limits and which products my people get?**

Use the Config page. In the Claude for Government admin portal, go to **Settings > Config**. That page is where tenant administrators and organization owners set product behavior for the people they manage, including session limits, which products members get, and telemetry.

Your tenant administrator works from the same page. It appears at both the tenant level and the organization level, with the same list of settings in each place. Some settings can only be set by a tenant administrator, though, and a setting locked by a higher level is read-only for your organization.